# Code review: a shell helper that re-enables Claude API keys

A pull request adds this helper, which calls the Claude API's Enable API Key endpoint to turn a disabled key back on. The author's note says it will be used for "any disabled key."

```bash
enable_key() {
  curl https://api.anthropic.com/v1/organizations/api_keys/$1/enable \
      -X POST \
      -H 'Content-Length: 0' \
      -H 'anthropic-version: 2026-10-21' \
      -H "Authorization: Bearer $ANTHROPIC_API_KEY" \
      -o /dev/null
}
```

**The request is well formed.** Enable API Key is a POST without a body, so `-X POST` with `Content-Length: 0` is right, and the bearer token goes in `Authorization`. The argument `$1` fills `api_key_id`, the endpoint's only path parameter, which is the key's ID as a string. Sending `anthropic-version` is optional, and keeping it is fine.

**Please remove `-o /dev/null`.** It throws away the response body, and the body is where this endpoint reports its own error codes, in `error.details.error_code`. An HTTP 403, for instance, may carry `api_key_requester_unconfirmed` or `sandbox_egress_restricted`, and without the body the operator can't tell which one occurred.

**Handle unlisted failures too.** If you add a `case` statement on the error code, include a default branch. Like any Claude API method, this one can also return the general HTTP errors.

**Correct the phrase "any disabled key."** A disabled Admin API key can be turned back on only in the Console, so this helper doesn't cover it. Add a comment above the function that sends the operator to the Console for Admin API keys. The same comment should say that archived and expired keys can't be turned back on.